`peek(accumulator::accumulate)` sits first in this Anthropic Java SDK pipeline, ahead of both `flatMap` filters. In that position it hands the raw events of a Claude stream to a `MessageAccumulator`, which builds the complete message, while the later steps narrow the events to text and print it as it arrives.

```java
streamResponse.stream()
    .peek(accumulator::accumulate)
    .flatMap(event -> event.contentBlockDelta().stream())
    .flatMap(deltaEvent -> deltaEvent.delta().text().stream())
    .forEach(textDelta -> System.out.print(textDelta.text()));
Message message = accumulator.message(); // throws unless the stream was read to its end
```